**`anthropic[google_cloud]` must be the one-size-fits-all extra for Claude on Google Cloud, given the name. Correct?**

The name is misleading you. Claude Models on Google Cloud comes in two forms, and the Anthropic Python SDK pairs each with its own pip extra according to who manages the offering:

```bash
# Claude Models on Google Cloud (Anthropic managed)
pip install "anthropic[google_cloud]"

# Claude Models on Google Cloud (Google managed)
pip install "anthropic[vertex]"
```

So `google_cloud` belongs to the Anthropic-managed offering, and `vertex` is what you install for the Google-managed one. Find out which of the two your project uses, then run the matching command.